**Q: Am I right that Claude's Thomson Reuters connection draws on Westlaw material?**

A: Yes, by way of CoCounsel Legal. The Thomson Reuters MCP connector links Claude to CoCounsel Legal, which Anthropic's article "Claude for the legal industry" says is grounded in Westlaw primary law, Practical Law guidance, KeyCite and the user's own documents. The article describes CoCounsel Legal as a fiduciary-grade system for end-to-end drafting, research, review and validation across all major practice areas, serving as an AI assistant for high-stakes legal work with transparent and verifiable outputs. It lists the connector under its own category, "Fiduciary-grade workflows."